**Q: Just built my first MCP server, and it starts with `node build/index.js`. What's the quickest way to poke at it from the terminal without writing a config file?**

Start the MCP Inspector's terminal interface (the TUI) and put your server's command right after the `--tui` flag:

```bash
npx @modelcontextprotocol/inspector --tui node build/index.js
```

Here `@modelcontextprotocol/inspector` is the Inspector package that `npx` runs, `--tui` selects the terminal client, and `node build/index.js` is the target. The Inspector calls this an ad-hoc stdio server, because you name it on the command line rather than in a catalog or config file. From the TUI you can explore the server's tools, resources, and prompts interactively, as in the web client.